An idle session can lose everything it wrote even though it wasn't running when its agent was paused. On a self-hosted Claude Managed Agents server, a pause ends the sandboxes of the agent's sessions whether they are busy or idle, and files kept only in a sandbox disappear with it. The sessions exposed to this total loss are the ones that have no `/workspace` volume.